**Two clocks in Security posture detection: `stored_at` and `created_at`**

Every Security posture activity that an organization copies from the Compliance API Activity Feed into its security information and event management (SIEM) system has two relevant times. `created_at` is one of the feed's own fields. `stored_at` is the name that Anthropic's sample detection rules give to the moment you stored the activity. Apart from `stored_at`, the sample queries use the Activity Feed's field names, and any other name in them, such as `allowed_user_ids`, is a list or alias of your own.

The two times can be far apart, because an activity can arrive late. That gap decides how rules are scheduled. By default, a rule covers the time since its last completed run, measured by `stored_at`. A rule that selected by `created_at` could pass over a period before a late activity from that period had landed. The sample queries leave this range out, so you add it yourself.

The rule that detects a burst of attestation changes by one person uses both clocks. It counts over a sliding window of `created_at`, since that reflects how fast the person worked and not how fast you ingested. It alerts only for a group that contains an activity stored since the rule's last run, yet it counts over everything you stored, so a late arrival joins the burst it belongs to.

Lateness also limits what a rule can conclude. An activity missing from your SIEM may still be on its way, or it may be a change that the Activity Feed does not record. Rules should therefore fire on an activity you stored, never on the lack of one.